**EU coverage in Rhizome AI: what's included?**

The Rhizome AI plugin's listing in the Claude Marketplace groups EMA and EU material together as one area of its datasets. That area holds EPARs, guidelines, committee documents, and orphan and PIP decisions. For trials it draws on both CTIS and EU CTR. It also includes EudraLex, MDCG guidance and EUDAMED. This EMA and EU group belongs to the main set of datasets that Rhizome describes, rather than to the 50+ additional databases the listing reserves for Enterprise accounts. Germany's BfArM/PEI is covered too, but Rhizome lists it separately with other national authorities such as the UK MHRA and Swissmedic.